**Building a transcript viewer for Claude Managed Agents: two panels, two Go techniques**

Imagine an internal tool that shows a Managed Agents session (beta, `client.Beta` in the Anthropic Go SDK). The left panel lists every event so far. The right panel shows the agent's current message growing as it is written.

The left panel needs an auto-paginating iterator, which requests later pages by itself, so the code has no page handling:

```go
iter := client.Beta.Sessions.Events.ListAutoPaging(ctx, session.ID, anthropic.BetaSessionEventListParams{})
for iter.Next() {
    event := iter.Current()
    fmt.Printf("%s: %s\n", event.Type, event.ID)
}
if err := iter.Err(); err != nil {
    panic(err)
}
```

The check on `iter.Err()` follows the loop because that is where a failure is reported.

The right panel uses live previews. Deltas, the partial pieces of a message, are requested when the stream opens through `EventDeltas`, a slice of `anthropic.BetaManagedAgentsDeltaType` in which `"agent.message"` selects agent message text. The SDK joins the pieces in an accumulator:

```go
stream := client.Beta.Sessions.Events.StreamEvents(ctx, session.ID, anthropic.BetaSessionEventStreamParams{
    EventDeltas: []anthropic.BetaManagedAgentsDeltaType{"agent.message"},
})
defer stream.Close()

var acc anthropic.BetaManagedAgentsEventAccumulator
for stream.Next() {
    event := stream.Current()
    acc.Accumulate(event)
    // on an event_delta: redraw the panel with acc.AgentMessageText(event.EventID)
}
if err := stream.Err(); err != nil {
    panic(err)
}
```

`Accumulate` sits outside any condition, because it has to see each streamed event regardless of type. `AgentMessageText` is the conditional part. It is called on an `event_delta` with that event's `EventID`, and what comes back is the full text gathered up to that point, so the panel replaces its contents instead of appending.